**Briefing: "Reducing cost and improving performance with Claude Platform"**

**Publication.** Lance Martin wrote this Anthropic article, which was published on September 8, 2026. The original version carried benchmarks reflecting the cost and performance of Opus 5 and Sonnet 5. Opus 5.5 launched on September 22, 2026, and Anthropic later re-ran several of the benchmarks to incorporate or highlight it.

**Main claim.** Cost and performance are often treated as a trade-off. Anthropic reports that, in practice, many applications on Claude Platform can spend less without giving up performance by making three fixes:

1. Maximize the prompt cache hit rate.
2. Remove anti-patterns from prompts when upgrading to frontier Claude models. Anti-patterns are prompt instructions or settings that hobble frontier models and can inadvertently increase costs.
3. Calibrate effort, the setting for how hard Claude works, to the task.

**Tooling.** Anthropic placed this guidance in the claude-api skill, which is used in Claude Code. For the second fix, the skill gained a command:

```
/claude-api prompt-audit
```

The command is run against prompts, skills or tool descriptions. Its reach is anything in the working directory, which includes application code that calls the Claude API as well as Claude Code's own configuration, such as CLAUDE.md or skills.

**Test of the audit.** Anthropic examined a migration from Opus 4.8 to Opus 5.5 on a customer support benchmark. Starting from a clean prompt, it produced six legacy prompts, each with a single planted anti-pattern: a retired thinking setting, a pair of contradictory refund rules, a manual scratchpad, "verify twice", "be maximally thorough", and a mandatory six-step procedure. Every prompt was run three ways: on Opus 4.8, on Opus 5.5 with only the model ID changed, and on Opus 5.5 after one run of the audit per prompt.